Your application still receives a normal response when the advisor model cannot be reached during a Claude API request. Imagine a research agent whose executor model (the lower-cost model producing most of the output) asks the advisor model for a plan, and the advisor call breaks. No request-level failure is raised. The executor is handed the error and finishes its work unadvised. The place where the failure is recorded is the `advisor_tool_result` block returned by the beta advisor tool.